Phase F and Phase G close out the document-building steps of Task 5 (Report Assembly) in the initiating-coverage skill, part of the equity-research plugin in Anthropic's anthropics/financial-services repository. In Phase F, Claude writes Page 1, the Investment Summary, and does so only after all the analysis is complete. The bullets on that page synthesize the entire report. Phase G follows, with Claude auto-generating the table of contents and adding page numbers to all pages.